**Q: Claude asked for `timeout_seconds: 1800`, though I declared the wait tool with `max_wait_seconds: 300`. Do I sleep for 30 minutes, then?**

**A:** No. With async tools on the Claude Messages API, the time limit for holding a `wait` call (leaving it unanswered) is the smaller of the two values, so 300 seconds here. The API enforces neither number, and your application applies the limit.

A plain sleep is also the wrong tool, because the limit is only one of three things that end the hold. Stop at whichever comes first:

- A running call has a result to send.
- The user sends a message.
- The time limit passes.

Both values are optional. When neither is set, there's no limit at all, so consider adding one of your own.